**Troubleshooting: a Java project on anthropic-java-aws 0.2.0 has no client for Claude Platform on AWS**

*Symptom.* A developer working with the Anthropic Java SDK wants to use Claude Platform on AWS. The project uses version 0.2.0 of the `anthropic-java-aws` module, and the developer cannot find the AWS client for that platform.

*Cause.* The client arrived in a later release. Version 0.2.0, dated 2026-04-09, listed one feature: it added the advisor tool to the module's API support, as a beta. The AWS client for Claude Platform on AWS was added about a month afterward, in version 0.3.0 on 2026-05-11.

*Diagnosis.*

1. Find the version of `anthropic-java-aws` that the project uses. The module sits inside the `anthropics/anthropic-sdk-java` repository but has its own version numbers, so read the number that belongs to this module.
2. Compare that number with the module's own changelog, where 0.2.0 and 0.3.0 appear as separate dated releases.
3. If the number is 0.2.0, the project predates the release that introduced the AWS client.

*Fix.* Move the module from 0.2.0 to 0.3.0.

*A possible mix-up.* Seeing the beta advisor tool in a project does not show that the Claude Platform on AWS client is there too. The two were added in different releases, the advisor tool in April 2026 and the AWS client in May 2026.